Half of Marcus's platform team tried Claude Code once and drifted away. As team lead, he has started drafting his own tips list for the chat channel but is unsure what to include.

The Claude Code champion kit, a Claude Help Center guide for people who encourage adoption on their team, already has one. Its quick-reference sheet is meant to be pinned in a channel or shared on its own. It lists the techniques that most reliably move someone from a first trial to daily use:

- Provide context with `@file` or `@directory/` references, or pasted logs.
- Press Shift+Tab for plan mode to review changes before edits.
- Run `/init` to generate `CLAUDE.md`, then add conventions.
- Save a `SKILL.md` in `.claude/skills/<name>/` to create a `/name` skill.
- Configure a Stop hook for a desktop notification when long tasks complete.
- Paste failing tests or stack traces back to Claude.
- Ask for a diff, or state "only change X."